**Q: What comes back when I archive a memory store? Just an empty success status?**

You get the store itself. The Claude API's beta endpoint `POST /v1/memory_stores/{memory_store_id}/archive` returns a `BetaManagedAgentsMemoryStore` object, which represents a named, workspace-scoped container for agent memories. Anthropic's example 200 response looks like this:

```json
{
  "id": "id",
  "archived_at": "2019-12-27T18:11:19.117Z",
  "created_at": "2019-12-27T18:11:19.117Z",
  "description": "description",
  "metadata": {
    "foo": "string"
  },
  "name": "name",
  "type": "memory_store",
  "updated_at": "2019-12-27T18:11:19.117Z"
}
```

It carries three timestamps (`archived_at`, `created_at`, `updated_at`), the `id`, `name` and `description`, a `metadata` map with a string value, and `type` set to `"memory_store"`. Archiving is irreversible, and a store that was already archived is returned unchanged.